**We A/B test the same agent on Claude Haiku 4.5 and Claude Sonnet 4.6. How do I stop thinking retention from being a hidden variable?**

Include the `clear_thinking_20251015` strategy in every request and set `keep` explicitly. Without it, the Claude API applies a default that varies by model class, and your two arms land on opposite sides: Claude Haiku 4.5 keeps thinking only for the turn in progress, while Claude Sonnet 4.6 keeps all prior thinking.

The strategy overrides that default, so both arms follow the `keep` value you chose. The same advice holds for any code that runs across multiple model classes. `clear_thinking_20251015` is part of context editing, a beta feature that requires the header `context-management-2025-06-27`.